A logistics coordinator named Tunde failed a quiz in a Claude Academy course twice and has started rereading every lesson, afraid that a third miss will lock him out or drag down his record.

He can simply try again. Claude Academy has no retake limit on quizzes, each attempt is graded fresh, and a previous failed attempt never counts against him.

One exception matters if he has been finishing several courses in one day. Completion badges, the credentials earned by passing a course's quizzes, have a daily limit. Once a learner reaches it, quizzes in courses where they don't have the badge yet stay closed until midnight US Pacific time. After that, Tunde can take the quiz again.